**Worked example: three ways to ask Claude Code to fix a test**

Lydia Hallie's August 14, 2026 article on getting value from Claude Code sessions reduces a session's cost to three quantities: how many tokens end up in the context, how many turns they stay there, and how many contexts run at the same time. Anything added to the conversation is sent again on each later turn. The re-sends come from the prompt cache, so they are cheap, but they are not free and they occupy context the model has to think around. A failing test shows how the first two quantities grow.

*Prompt one: "the tests are failing".* Claude must first work out which tests. That takes a grep or two and a few opened files, and all those results remain in the context long after they stop being useful.

*Prompt two: "Fix the failing test in utils.test.ts".* The search disappears, and the file costs one Read call.

*Prompt three: "Fix the failing test in @utils.test.ts".* The @-mention has Claude Code attach the file to the message before anything is sent, so it is in the very first request and no Read call occurs. The file is no smaller in the context, and mentioning it again later would generally attach a second copy.

After the edit, Claude runs the tests, and their output joins the conversation just as a file does. Size decides what happens next. Past 30,000 characters, Claude Code writes the output to a file and adds only a short preview and the path; `BASH_MAX_OUTPUT_LENGTH` changes that limit. A runner that prints 400 passing tests one line at a time stays under it, so all 400 lines become part of every remaining turn.